`CLAUDE_CODE_DISABLE_ATTACHMENTS=1` is an environment variable that turns off three kinds of context Claude Code adds to the conversation: task list nudges, file-changed notes and the skill list. It has a side effect, which is that `@` file mentions are sent as plain text and no longer expanded into file content. The list of available subagents and background task notifications are unaffected and still arrive. In the Claude Agent SDK, pass it through the `env` option.